`REMOTE HOST IDENTIFICATION HAS CHANGED`, seen in the Claude Desktop older-servers SSH check (Claude for Government and Claude Desktop on third-party, or 3P) after a host key was recently added, requires verification. On the server itself, not over that connection, get the fingerprint of the key type that the warning names. If it doesn't match the warning, stop and contact your security team. Otherwise remove the saved key using the warning's host name, rerun the check, and trust the server only if the prompt shows the same fingerprint.

```bash
# On the server (ECDSA key, Linux or macOS)
ssh-keygen -lf /etc/ssh/ssh_host_ecdsa_key.pub
# On your computer
ssh-keygen -R git.example.com
# For a port other than 22
ssh-keygen -R "[git.example.com]:2222"
# Rerun the check
ssh -o "KexAlgorithms=-diffie-hellman-*,mlkem*,sntrup*" -o "HostKeyAlgorithms=-ssh-dss*,ssh-rsa*" -p 22 git.example.com
```